**Advanced: raw configuration** on the **Plugins** card is where a Claude for Government tenant administrator can lock the plugin list. The card is under **Settings > Config** in the admin portal. Plugins are normally added at either the tenant or the organization level, and once the tenant administrator applies the lock, the list becomes read-only for organizations.